**What to settle before Claude begins a financial analysis**

Three questions are worth answering at the opening of a financial analysis session with Claude: what the work is for, what data exists to support it, and what counts as a match.

The purpose comes first. When an analyst states the end goal upfront, Claude can propose approaches that suit it. A person who writes that the aim is to identify investment candidates gives Claude something to shape its suggestions around.

Data comes next. Reported metrics vary from one company to another, and the historical record that Claude can reach through its financial integrations may be incomplete. For that reason an analyst confirms availability before designing the analysis, with questions such as "Can you retrieve segment data through Daloopa?" or "What S&P Global financial data can you access through Kensho?" Daloopa is the integration that focuses on SEC filings and fundamentals, and Kensho provides S&P Global market data and business relationships. The early check saves time, and the analyst can adapt the method to whatever turns out to be accessible.

The definition of a match is the third question, and it weighs most when the task is building a screen or finding candidates to invest in. "Find me good value stocks" is a poor prompt for that task. "Find companies with P/E below 15, positive free cash flow, and revenue growth above 5%" is a good one, where P/E means the price-to-earnings ratio. Those specific conditions lead Claude to companies that fit the analyst's own investment philosophy and screening parameters.